**Q: We need a check on file edits, an audit of MCP tools and a general log, all before tool calls. Can one event in the Claude Agent SDK hold all three scopes?**

Yes. Put three entries under `PreToolUse`, each with its own matcher (the pattern tested against the tool name). In Python:

```python
"PreToolUse": [
    HookMatcher(matcher="Write|Edit|NotebookEdit", hooks=[file_security_hook]),
    HookMatcher(matcher="^mcp__", hooks=[mcp_audit_hook]),
    HookMatcher(hooks=[global_logger]),
]
```

In TypeScript:

```typescript
PreToolUse: [
  { matcher: "Write|Edit|NotebookEdit", hooks: [fileSecurityHook] },
  { matcher: "^mcp__", hooks: [mcpAuditHook] },
  { hooks: [globalLogger] }
]
```

Both lists go in the `hooks` field of your options. The first entry is an exact list of three tools, the second is a regex for MCP tool names starting with `mcp__`, and the third doesn't filter by tool name. Each hook name stands for a callback that you define.